A marine biology master's student has a forty-page thesis chapter and a symposium slot next week. Her first attempt at slides was a string of paragraphs pasted from the paper, and she can't tell which results will hold a room's attention.

Claude Academy has a use case for this problem, "Turn research into presentations." It is listed under Education, runs in Claude.ai and takes about 15 minutes. She gives Claude the paper and its supporting data, and Claude translates the findings into slide outlines and speaker notes. Those materials show what is compelling in the work, how to structure the story and which visuals would help. The result is a framework for building her presentation, so she supplies the research expertise while Claude extracts themes, restructures content and handles formatting details.